**`allowClaudeInChromeWithManagedMcp` in Claude Code**

`allowClaudeInChromeWithManagedMcp` is a Claude Code setting that lets users run Claude in Chrome alongside the fixed MCP servers that an administrator deployed in `managed-mcp.json`. The administrator sets it to `true` in the device's own managed settings, and it requires Claude Code v2.1.282 or later:

```json
{
  "allowClaudeInChromeWithManagedMcp": true
}
```

The setting does not override the denylist. If `deniedMcpServers`, the list of blocked MCP servers, contains an entry for `claude-in-chrome`, the server stays blocked with the setting on.